A developer who maintains a message broker wants to know where an automated review of her settings will begin looking for weak spots. In the Claude Security plugin for Claude Code, the configuration interaction audit (stage 3 of the attack-surface-analysis skill) answers this in step 2. Claude lists the program's security mechanisms: authentication, authorization, transport security and certificate verification, cryptographic parameter selection, sandboxes and privilege dropping, input validation and strictness modes, resource and rate limits, and audit logging.

For each mechanism, Claude records two things. The first is its enforcement points, meaning the code locations where the check actually executes. The second is the set of protected handlers or resources that the check guards. Later steps of the audit work from these records, tracing which configuration options can influence each check.